**Briefing: constraints on Claude Managed Agents environments and sessions**

Several Claude Managed Agents operations succeed only under particular conditions. The points below come from the API reference in Anthropic's launch-your-agent repository, which was read from the docs on 2026-06-14 and refreshed on 2026-09-21. That reference says the live docs take precedence when a call fails on a field name.

*Environments,* the reusable networking and package configuration for runs:

- Creating one with `packages` and `limited` networking returns a 400 unless `"allow_package_managers":true` is present. That flag and `allow_mcp_servers` both default to false.
- Values in `allowed_hosts` are hostnames such as `api.example.com` or `*.example.com`, written without a scheme.
- The available package managers are apt, cargo, gem, go, npm and pip, with caching across sessions.
- Two environments in one workspace cannot share a name.
- Deletion is blocked while any session references the environment.

*Sessions,* which are individual runs:

- The four statuses are `idle`, `running`, `rescheduling` and `terminated`. A session begins `idle` if it had no `initial_events` and goes back to `idle` when the run finishes. An unrecoverable error or archiving leaves it `terminated`.
- Archiving is unavailable while a session is running, so an interrupt has to come first.
- `agent.tools` and `agent.mcp_servers` can be changed only while the session is idle. The request is `POST /v1/sessions/$SESSION_ID` with `{"agent":{"tools":[...],"mcp_servers":[...]}}`, and it fully replaces those arrays for that session only.
- A memory store cannot be added to an existing session. It goes in the `resources` array at creation, as an entry with `"type":"memory_store"`, a `memory_store_id`, `access` and `instructions`.